**Token rotation through `resources().update(...)`**

Calling `client.beta().sessions().resources().update(...)` with a new `authorizationToken` rotates the GitHub token of a repository mounted on an existing Claude Managed Agents session (beta). The Anthropic Java SDK expresses the change as an update to the repository's resource. Below, `repoResourceId` is that resource's ID, read beforehand from `client.beta().sessions().resources().list(session.id())`.

```java
import com.anthropic.models.beta.sessions.resources.ResourceUpdateParams;

client.beta().sessions().resources().update(repoResourceId, ResourceUpdateParams.builder()
    .sessionId(session.id())
    .authorizationToken("ghp_your_new_github_token")
    .build());
```